**Linking a tool's output to the request that asked for it**

Every result sent back to Claude through the Claude API has to identify which tool call it answers. Claude's request, the tool use block, carries an `id`, and the result must repeat that same value. If the request has the ID `ab3`, its result must refer to `ab3`. The field of the `tool_result` block that holds this matching value is `tool_use_id`, filled in Python from the request stored as `tool_use`:

```python
{"type": "tool_result", "tool_use_id": tool_use.id, "content": "20", "is_error": False}
```